The Flourish Connector for Claude lists ten tools on its Claude marketplace page:

- `flourish_list_templates`
- `flourish_list_visualisations`
- `flourish_get_template_details`
- `flourish_get_visualisation_data`
- `flourish_get_visualisation_settings`
- `flourish_create_visualisation`
- `flourish_duplicate_visualisation`
- `flourish_update_visualisation_data_bindings`
- `flourish_update_visualisation_data`
- `flourish_update_visualisation_settings`

Every name begins with the prefix `flourish_`, followed by a verb and then an object. Wherever the word appears in a tool name, it is spelled "visualisation" with an s.